**Field cheat sheet for Managed Agents stream events in Go?**

*I've got the type switch working on my Claude Managed Agents stream and keep guessing wrong: `event.Text`, `event.Message`, and so on.*

Once `switch event := current.AsAny().(type)` has narrowed the union from the Go SDK's beta `StreamEvents` stream, each type has its own field to read:

| Type in the `anthropic` package | Field |
|---|---|
| `BetaManagedAgentsAgentMessageEvent` | `event.Content`, then `block.Text` on each block |
| `BetaManagedAgentsAgentToolUseEvent` | `event.Name` |
| `BetaManagedAgentsSessionStatusIdleEvent` | `event.StopReason.Type` |
| `BetaManagedAgentsSessionErrorEvent` | `event.Error.Message` |

The agent's text is one level down, so range over the blocks:

```go
for _, block := range event.Content {
    fmt.Print(block.Text)
}
```

An idle `StopReason.Type` of `"requires_action"` means the session is waiting on you, and an error event can leave work open. Keep streaming in both cases.